**True or false? Five claims about EFS and Enterprise Data Controls on Claude Platform**

Enterprise Frontier Safeguards (EFS) is beta Zero Data Retention for eligible organizations that use Claude's most capable models, with data written to a bucket that the organization owns. Anthropic-managed storage is the default, where Anthropic stores encrypted copies of a workspace's prompts and responses.

**1. "We can enable EFS for half of the traffic inside one workspace."**
False. After EFS takes effect in a workspace, it covers every request to every model there. Partial coverage takes separate workspaces, one with EFS and one without.

**2. "Adding a workspace for EFS will disturb the keys that our running services use."**
False. A newly created workspace has no effect on the workspaces you already have, and their Developer API keys are left as they are.

**3. "Turning off Anthropic Human Review is possible only with EFS."**
False. Anthropic Human Review, in which people at Anthropic review flagged cases, is always off under EFS. Enterprise Data Controls also let an organization turn it off on Anthropic-managed storage.

**4. "Enterprise Data Controls include a choice about encryption."**
True. Besides the review setting, they let an organization use a customer-managed key on Anthropic-managed storage.

**5. "Access Transparency depends on having a customer-managed key."**
False. With Enterprise Data Controls on Anthropic-managed storage, there are two routes to it. A customer-managed key can turn on Access Transparency, and turning off Anthropic Human Review can as well.

A workspace that uses these controls on Anthropic-managed storage is still not on EFS, since EFS requires your own bucket.